Indexing and searching both convert text to vectors, but their inputs differ: many chunks when the knowledge base is built, a single question when it is searched. The Claude Cookbook's March 14, 2024 Python notebook on Claude RAG (retrieval-augmented generation) agents with LangChain v1 uses a separate method for each. A list of chunk texts goes to `embed.embed_documents(texts)` before being upserted to Pinecone, and the agent's search string goes to `embed.embed_query(query)` at retrieval time. Both methods belong to `embed`, an instance of LangChain's `VoyageEmbeddings` configured with Voyage AI's `voyage-2` model.